**Q: I'm new to Cora in Claude. Do I have to sit there and ask for everything by hand each time, or can some of the customer work happen without me?**

Some of it can be automated. Cora's listing in the Claude Marketplace first describes what you can do on request, such as querying customer data, generating account briefs and updating your CRM, and then says, "Then automate it." The mechanism is Cora agents, which you build and schedule. According to the listing, these agents "watch for signals and run the work themselves," so scheduled agents carry out the work without you requesting each step.